**Which edits to a Terraform-managed skill would cost me its version history?**

Two of them. In the Anthropic Terraform provider, changing an `anthropic_skill` resource's `display_name` replaces the skill, and so does changing the `name` in `SKILL.md`. Replacing a skill deletes all of its versions. Other file edits publish a new version instead.

If you want the change anyway, turn off deletion protection first. The `deletion_protection` argument defaults to `true`, and while it's on, a plan that includes such a replacement fails. The provider reads the setting from state, so apply the change that turns protection off on its own, and make the name change in a later apply.